**Q: I'd love a chart for my students where the first row is done for them as an example and the rest is empty. Can the `k12-lesson-plan-creation` skill's lesson file express that?**

It can, with the `fill_table` block in `lesson.json` (anthropics/k12-teacher-skills). This block is an organizer students write into, such as an observation log, comparison grid or evidence collector. Giving `rows` as a count produces blank rows. Giving `rows` as a list mixes filled and blank rows, so this value shows a worked first row and then write-in space:

```json
[["cap","cape"], [], []]
```

A labeled row with blank cells looks like `[["Shell", "", ""]]`. In that case the instruction line above the table should say what goes in the blank, such as a ✓, yes/no or a word.